Claude for Manufacturing's daily-production-report skill gives Claude three steps for an asset that is in the production plan but missing from the OEE data. Claude names the asset as not reported, leaves it out of the plant average, and says in the report that it was excluded. The skill's OEE reference puts the principle as "A missing asset is not a 0% asset." OEE here is the product of availability, performance and quality.